Code execution, tool use, Agent Skills, and Claude Managed Agents are all available to AWS customers through AWS, as are the Message Batches, Files, and Messages APIs. These are the capabilities Anthropic named when explaining what the full Claude Platform covers in its generally available AWS offering, Claude Platform on AWS.